Omar, a desktop support technician, has just pushed Claude Code's example HIPAA settings to a fleet of laptops and wants proof they took effect. The HIPAA settings example README in the anthropics/claude-code repository says to run four checks on one managed computer after deploying, and again after every edit.

First, confirm the settings loaded. Second, ask Claude to run this command, which should fail:

```
curl https://example.com
```

Third, ask Claude to run this, with the organization's Git host in place of the placeholder:

```
curl -I https://github.example.com
```

It should get an HTTP response, because that host is in `sandbox.network.allowedDomains`, the list of hosts sandboxed commands may reach. Fourth, confirm that the OpenTelemetry collector receives Claude Code events and that the `prompt` attribute of `user_prompt` events reads `<REDACTED>`.